The backend of an online furniture store writes product descriptions with Claude in two ways: one at a time when a seller clicks a button, and in large overnight runs. Its developer wants the smallest ready-made AWS permission set that covers both. On Claude Platform on AWS, the answer is `AnthropicInferenceAccess`, the narrowest AWS managed policy sufficient to run inference. It handles synchronous calls and batch jobs alike.

Attaching it to the backend's IAM principal grants these actions: `Get*`, `List*`, `CreateInference`, `CreateBatchInference`, `CancelBatchInference`, `DeleteBatchInference`, `CountTokens`, and `CallWithBearerToken`. `CreateInference` authorizes `POST /v1/messages` for the button clicks, and `CreateBatchInference` authorizes `POST /v1/messages/batches` for the overnight runs. Batch results are downloaded through `GetBatchInference`, which the `Get*` wildcard includes.